# On-call runbook: a rise in `thread_not_found` from the Claude Messages API

**Background.** The service uses message threads (beta), where the Messages API keeps a conversation briefly and continue requests send only new messages. The error does not state its cause, so you must infer it from the service's own logs.

**Step 1: confirm the error.** Read `error.details.error_code` on the 404 responses. Only `"thread_not_found"` is covered here. A 404 caused by an unknown model is a different problem and should not set off a replay, which is a resend of the full conversation in a new create request.

**Step 2: measure the gap between turns.** Expiry comes 5 minutes after a thread's last request, and each response the API stores starts those 5 minutes over. Failures that follow longer pauses, such as a wait for a human to approve a tool call, point to expiry. You can't inspect the thread to verify this, because the API has no way to list or read message threads.

**Step 3: look at recent deploys.** Did credentials change mid-conversation? Continuing from an organization, workspace, user or service account other than the one that created the thread causes this error. Each thread needs one API key and workspace throughout, and on Claude Platform on AWS one IAM role or user.

**Step 4: examine the previous turn.** The API may not have stored it. A turn written by a fallback model is one example, and a turn ending in a tool call that `max_tokens` cut off is another.

**Step 5: examine the new messages.** Content that the stored conversation can't accept also triggers the error, such as the first image after a history with no images.